Rafael is assembling a Claude Code plugin for his research lab with a skill, a hook script and a background log watcher. He plans a wrapper script that works out the plugin's location and hands it to each piece.

Claude Code already supplies it through three plugin path variables: `${CLAUDE_PLUGIN_ROOT}`, `${CLAUDE_PLUGIN_DATA}` and `${CLAUDE_PROJECT_DIR}`. They reach components in two ways.

Substitution replaces the variable where it is written. That happens in skill, command and agent content, in hook and monitor commands, and in MCP and LSP server configurations.

Export places the variables in a process's environment. Hook, MCP and LSP processes receive them this way.

Rafael's hook script can therefore read them from its environment. For the log watcher, which is a plugin monitor, he writes the variable into its `command`.